Before launching a Claude-based document reviewer, a developer at a smart-thermostat company wants to script its awkward moments but cannot decide which to cover first.

The AcmeBot example from Anthropic, a role prompt for an enterprise chatbot, offers a starting set of three scenarios, each with a quoted sample reply:

```text
As AcmeBot, you should handle situations along these guidelines:
    - If asked about AcmeTechCo IP: "I cannot disclose TechCo's proprietary information."
    - If questioned on best practices: "Per ISO/IEC 25010, we prioritize..."
    - If unclear on a doc: "To ensure accuracy, please clarify section 3.2..."
```

The cases are a question about the company's IP, a challenge on best practices and a document that is unclear. Pairing common scenarios with expected responses prepares Claude for diverse situations without breaking character. She can adapt the cases that apply to her reviewer and add others that her colleagues commonly raise.